**Which learning barriers is RileyBot supposed to remove?**

Anthropic's case study names three common barriers that RileyBot's Claude-powered platform removes for K-12 students: fear of asking questions, waiting for teacher assistance, and the need for personalized support.

RileyBot architect Adam Webster explained the first one. He said kids are brave enough to put a hand up and ask a question, but if they get an answer and still don't understand, raising that hand again can feel incredibly daunting. "With RileyBot, you can ask again without judgment," he said. "Eventually you understand, and that's huge for kids."